While preparing for a review, an advisor named Luis wants a quick online look at one market topic his client mentioned. His standing instructions already say "use the web when it helps", and he assumes that covers it.

Under the `pre-meeting` skill in Anthropic's Claude for Financial Advisors plugin, that general line is not specific enough. Claude searches the web when the advisor asks for a search, or has given specific guidance on when and where to use one, whether in the request, later in the conversation or in their own instructions.

Once Luis asks directly, the skill tells Claude to do as he said and no more widely. Claude tells him in the reply that the results are from the web and not from a vetted provider, and puts them in the chat unless he named another place. Wherever they land, they carry that same marking.